An evaluation for choosing a Claude model, meaning a set of example inputs scored for output quality, should work its way up the tiers in order:

1. Run the examples through Claude Haiku (currently Claude Haiku 4.5). If the quality holds, stop there.
2. If it doesn't hold, step up to Claude Sonnet (currently Claude Sonnet 5).
3. Use Claude Opus (currently Claude Opus 5) only when the task needs it.

Stopping at the first step saves a lot of money.